This hand-written Anthropic profile config does not state which format version it follows:

```json
{
  "authentication": {
    "type": "oidc_federation",
    "federation_rule_id": "fdrl_..."
  },
  "organization_id": "00000000-0000-0000-0000-000000000000"
}
```

The Claude SDK handles such a file as the current version. The missing top-level field is a `major.minor` string like `"1.0"`, which the SDK fills in on its own and which both the config and credentials files carry. Its name is `version`.